Agent-specific risk is near zero, and reviewers should move quickly, when an AI agent takes in nothing that an attacker could plausibly have written or altered. That is the guidance of Anthropic Deputy CISO Jason Clinton. Outside email, the open web, third-party documents and public repositories are all inputs an attacker might write or change. Anthropic's four-question agent risk framework calls such material untrusted content and asks about it first.